`x-request-id` is a fully supported header in the Claude API's OpenAI SDK compatibility layer, which Anthropic offers so that an official OpenAI SDK can call Claude models. Its value is the Claude API request ID. The header takes the place of `request-id`, so code that reads headers directly through this layer should use the name with the `x-` prefix.